Say you submitted a connector so that Claude would offer its users **Continue with Claude** (beta), and the Claude Console row now reads neither **In review** nor **Live**, nor **Not approved**. Approval may already have happened, since an approved connector waits for Anthropic to switch the dialog box on, and during that wait the dialog box is still confined to the test page. A second submission isn't wanted in that case. Anthropic support can confirm the approval. The value that the **Sign-up with Claude** column shows throughout this wait is **Test link only**.